A contributor to a Claude SDK who needs to put several values into one header joins them with commas, and the shared rules name two headers that work this way. One is `anthropic-beta`, which carries beta values. The other is `x-stainless-helper`, for which merging goes through the existing helper. Both points are recorded in CLAUDE.md, the guide for human and AI contributors in the GitHub repository anthropics/anthropic-sdk-typescript.